A general manager at a mid-sized foundry feels embarrassed that his main business software runs on a server in the building, is about ten years old, and offers no way for other programs to call it. He assumes his plant is too far behind to connect to Claude.

The `custom-connector` skill in the Claude for Manufacturing plugin sees it differently. According to the skill, SAP and Infor have the largest installed base in manufacturing, and neither has an official MCP for business data. It adds that a large share of what runs a mid-market plant is on-prem, a decade old, and has a SQL database but no API at all. Its verdict: "That is not a failure case. It is the normal case". The skill exists to turn "your system isn't supported" into scoped, buildable work with a known ceiling.